Before launching paid or state-changing work, an application can check whether the same job already exists. If the job is in progress, it returns that job. If the job is finished, it returns the stored result. Either way, the work doesn't run twice. The check guards against a rare case on the Claude Messages API in which Claude calls a slow tool again and leaves the first call's late result unused. Making a repeat call safe is part of building with async tools, where results arrive after an initial `"running"` answer.